"Where do all these failures go?" asked a developer at a wine-cellar catalog, who had been sending every failed connection attempt from Claude to the site's home page. The catalog uses sign-up from a connector, part of the signing in with Claude beta.

Most outcomes belong back with Claude. Claude's request is the authorization request that Claude sent to the catalog's authorization server, and it carries a `redirect_uri` and a `state`. Outcome redirects such as `error=access_denied` and `error=server_error` use both values from that request, not the `state` that the catalog made for its own sign-in request to `auth.claude.com`.

Two cases differ. An unmatched returned `state`, or a missing or wrong `iss`, goes to an error page on the catalog's own site. A request saved more than 30 minutes earlier gets no redirect, because Claude refuses it.